The 1M or 200k token context window of a Claude model covers output as well as input, and thinking is part of that output. In a Claude API conversation that mixes thinking with tools, the limit can be reached while Claude is still thinking. The output is then cut off inside the thinking block, and the turn ends with no text response. This can happen even on a model that strips previous thinking blocks, such as Claude Haiku 4.5, because the current turn's thinking still counts.